**Claude Opus 5: design focus and easy-task performance**

Claude Opus 5 is built for complex agentic coding and enterprise work, and long-horizon agentic tasks are a particular strength. Easier jobs are not a weakness. On tasks such as single-turn edits, where one request yields one change, the model also performs well. What differs is the size of the improvement, since the gap between Claude Opus 5 and prior models is smaller on those easier tasks than on difficult coding.